**Our users want to try a different approach halfway through a chat, but they're nervous about losing the thread they already have. How do I give them both with the Claude Agent SDK?**

Fork the session with `fork_session()`, then continue the fork by passing its ID as `resume` in `ClaudeAgentOptions`. New turns go into the fork, and the original session stays unchanged. Afterwards, `list_sessions()` returns the two as separate rows with independent histories. In Python (`claude-agent-sdk` v0.1.51 or later), you can mark the fork in your list like this:

```python
for s in list_sessions(directory=DEMO_DIR):
    marker = "(fork)" if s.session_id == fork.session_id else "      "
    print(f"{marker} {s.session_id[:8]}  {s.custom_title or s.summary[:50]}")
```

`DEMO_DIR` is the project directory and `fork` is the return value of `fork_session()`.